**I'm new to the Claude Agent SDK and writing in TypeScript. Is there a way to stick a label like "needs-review" on a past conversation, and take it off again later?**

Yes, that label is called a tag, and `tagSession()` handles both jobs. Its signature is `tagSession(sessionId: string, tag: string | null, options?: SessionMutationOptions): Promise<void>`. The first argument is the session's UUID. A string as the second argument sets the tag, and `null` clears it.

```typescript
import { listSessions, tagSession } from "@anthropic-ai/claude-agent-sdk";

const [latest] = await listSessions({ limit: 1 });

if (latest) {
  await tagSession(latest.sessionId, "needs-review"); // set
  await tagSession(latest.sessionId, null);           // clear
}
```

The `tag` argument is required, so to remove a tag you pass `null` explicitly.